Claude Opus 3 was the subject of a deprecation announcement from Anthropic on June 30, 2025. The news came a little over a month after Claude Opus 4 launched on the Claude Platform on May 22, 2025. Among the Opus models, the June 30 announcement named only Claude Opus 3, and Anthropic pointed readers to its Model deprecations page for details.